A wedding-planning tool has Claude build a seating spreadsheet by running code. Couples come back days later with changes, and the developer's workaround is to have Claude rebuild the file from scratch on every visit.

The Claude API's code execution tool runs code in a sandboxed container on Anthropic's infrastructure. These containers persist for 30 days and can be reused across requests, which keeps their files available. The developer extracts `container.id` from a response and passes it as `container` later. In Python:

```python
response = client.messages.create(
    model="claude-opus-5-6",
    max_tokens=16000,
    messages=messages,
    tools=[{"type": "code_execution_20260120", "name": "code_execution"}],
    container=saved_container_id,
)
```

Here `saved_container_id` is the `container.id` stored from the earlier response. A couple returning next week can pick up the same spreadsheet. The app should not rely on the container beyond 30 days.